**Many small `part-*.jsonl` files in a session folder**

An S3 bucket that holds numerous JSONL files for a single Claude Agent SDK session is showing an append-by-new-file design: each write adds another part file. Reading the transcript back means listing those parts, putting them in sorted order and joining them. The files are named `s3://{bucket}/{prefix}{projectKey}/{sessionId}/part-{epochMs13}-{rand6}.jsonl`. This layout belongs to `S3SessionStore`, the reference adapter (unpublished on npm, not maintained for production) for the Claude Agent SDK for TypeScript, where `append()` does the writing and `load()` does the reading. Beyond 1000 part files, `load()` still paginates correctly, but its latency grows linearly.